Five hotel brands, each a linked organization under one parent organization, feed a shared Claude usage dashboard. The developer behind it built a rotation that hands every worker a different key and a different brand, with each worker throttled to 600 calls a minute. The workers still receive 429 Too Many Requests responses.

On the Compliance API, the limit of 600 requests per minute belongs to the parent organization. Every key, every linked organization and every `/v1/compliance/*` endpoint draws on that one allowance, so five workers at 600 each are asking for five times what exists. Remote session endpoints carry a second request budget on top of it.

The rotation should give way to one throttle that keeps all workers together within 600 per minute. For the Activity Feed at `/v1/compliance/activities`, setting `limit=5000`, the maximum page size, retrieves more activities per request.